To learn what went wrong with a Claude API call, parse the error body as JSON, the format the API always uses for errors. A missing resource, for instance, yields this:

```json
{"type": "error", "error": {"type": "not_found_error", "message": "The requested resource could not be found."}, "request_id": "req_011CSHoEeqs5C35K2UUqR7Fy"}
```

Expect unfamiliar values over time, since the versioning policy permits new error types and expanded contents. The two values guaranteed inside the top-level `error` object are `type` and `message`, and the identifier for tracking and debugging is `request_id`.